**What kind of data is off limits in a workspace running Enterprise Frontier Safeguards?** *Writing usage guidelines for my team and want to get the hard rules right.*

Put protected health information (PHI) on the prohibited list. Enterprise Frontier Safeguards (EFS), in beta on Claude Models on Google Cloud (Anthropic managed), is not a HIPAA-eligible service, and a Business Associate Agreement (BAA) with Anthropic doesn't extend to it. Holding a BAA therefore gives no permission to send PHI to an EFS workspace.

Because EFS applies to every request to every model in a workspace where it's on, the rule covers all traffic in that workspace. Workloads with PHI belong in a separate organization that has HIPAA readiness turned on.